**One auto memory directory across several repositories in Claude Code**

By default, Claude Code gives each git repository its own directory for auto memory, Claude's self-written notes. On v2.1.234 or later, several projects can use one directory instead. Fix the name of the `<project>` folder under `<config dir>/projects/`, and every project launched with that config directory shares it, regardless of repository. To do this, set the variable `CLAUDE_CODE_PROJECT_DIR_NAME` alongside `CLAUDE_CONFIG_DIR`.